**Briefing: the on-demand webinar "Claude Security: Putting Claude to Work for Defenders"**

**Subject.** This Anthropic webinar, available on demand, covers Claude Security, Anthropic's product for scanning a codebase and producing fixes. The webinar page described Claude Security as being in public beta for Claude Enterprise customers.

**Premise.** Anthropic's webinar page argues that security teams today should watch one number, the time that passes from a scan to a shipped fix, and it says that Claude Security is built around closing that gap.

**Demo.** The agenda item titled "Scan to fix, live" is a full walkthrough. It starts at the first scan, moves to a validated finding, and ends with a targeted patch worked through in Claude Code. The page summarizes this path as going "from first scan to merged fix."

**Fit with existing tools.** Under "Where it fits in your stack", the webinar covers how teams adopt the product. Anthropic says that teams are slotting Claude Security into the AppSec (application security) review, triage, and detection workflows they already have, "without ripping anything out."

**Questions.** The webinar closes with an open Q&A with the team that built Claude Security. Attendees were invited to bring questions on three topics: deployment, integration, and roadmap.